**I've been running campaigns with the Email Marketing for GoHighLevel plugin for a while. Suppose I want something in GoHighLevel that has nothing to do with email and none of the email skills apply. Is there a catch-all?**

There is one, called more-gohighlevel-tools. This skill in MakeBox's Email Marketing for GoHighLevel plugin for Claude reads or changes parts of GoHighLevel other than email campaigns, and it shows everything MakeBox can do there. Its description says to use it when no other installed skill fits. The plugin's listing says the MakeBox tools amount to more than 700 actions, including ones for contacts, calendars, deals, workflows and invoices.